**Fast and standard inference modes for a Bedrock agent**

Significantly faster output token generation, at premium pricing, is what the `fast` inference mode offers compared with `standard`, the default mode. Support for `fast` is not universal across models, and an invalid combination is rejected when the agent is created. For a Managed Agents agent on Amazon Bedrock, the Anthropic Terraform provider exposes the mode as `speed`, a read-only string in the `model` block of `anthropic_beta_bedrock_agent`.